Requests that still set `temperature`, `top_p` or `top_k` run into a breaking change when the target is Claude Opus 4.7 or Claude Opus 4.8, so a migration strips those three parameters. Code containing `thinking: {type: "enabled", budget_tokens: N}` is rewritten to `thinking: {type: "adaptive"}`, which drops the `budget_tokens` field. A developer can have these edits made by running `/claude-api migrate`, which belongs to the `claude-api` skill bundled with Claude Code.